**Q: I'm following an older example that creates a Skill in Ruby with `display_title:` and later reads `latest_version`. Are those names still current?**

No, both were renamed in version 1.67.0 (2026-08-27) of the Anthropic Ruby SDK. On `Anthropic::Beta::BetaSkill`, the Skill object returned by `client.beta.skills.create`, `retrieve` and `list`, the changes were:

- `display_title` became `display_name`.
- `latest_version` became `latest_version_id`.

The first rename applies to input as well as output: the keyword you pass to `client.beta.skills.create` is now `display_name:` in place of `display_title:`. On 1.67.0 or later, change the keyword in your create call and switch any reads to `display_name` and `latest_version_id`.